**Files reached the sandbox on Compose but not on Kubernetes. What differs?**

*We prototyped self-hosted Claude Managed Agents on Docker Compose, and attached files appeared in sandboxes as soon as the file store was set. On Kubernetes they don't. We also launch a few workers by hand.*

Copying files in and out of sandboxes starts differently depending on how the sandboxes run:

* **Docker Compose:** Copying begins when you turn on the Files API, which explains your prototype.
* **Kubernetes:** Turning on the Files API isn't enough. You also turn on copying as its own step, which adds an extra container to each sandbox pod and includes setting `sandbox.files.enabled` to `true` in each environment's sandbox values file.
* **Workers that you start yourself:** These need another way to move data in and out.

The Files API is in preview on self-hosted servers.